Carla, a marketing director, asks for a catch-up on the week's activity. Partway through, her email service begins refusing requests because too many were sent.

Anthropic's Enterprise Search plugin handles this through its source-management skill, which gives Claude four steps for a rate-limited source. First, do not retry immediately, out of respect for the limit. Second, continue with other sources so that the entire search isn't blocked. Third, inform the user with a note in this form:

```
Note: [Source] is temporarily rate limited. Results below are from
[other sources]. You can retry in a few minutes to include [source].
```

Fourth, for digests that are rate limited mid-scan, note which time range was covered before the limit hit. That last step applies to Carla's digest, and it shows her which part of the week the email scan reached.